**Forum answer: "We run Claude on Google Cloud. Is our OpenTelemetry support the same as the Claude API's?"**

*The question.* "Our team uses Claude through Google Cloud. A colleague who works directly on the Claude API traces both ordinary requests and agent sessions with OpenTelemetry. Can we count on the same?"

*The answer.* It depends on which of the two Google Cloud offerings you use, so find the full name first. It ends in either "(Anthropic managed)" or "(Google managed)".

Start with what your colleague has. OpenTelemetry is the vendor-neutral standard for tracing requests, and the Claude API has two APIs with the status "Available" for it: the Messages API and Managed Agents, which runs agent sessions. Both cover all models.

If you are on Claude Models on Google Cloud (Anthropic managed), you are in the same group as the Claude API. Messages API requests and Managed Agents both have OpenTelemetry support, on all models.

If you are on Claude Models on Google Cloud (Google managed), your group is a different one. You share it with Microsoft Foundry, Amazon Bedrock and Amazon Bedrock (bedrock-runtime). All four have OpenTelemetry available for the Messages API on all models, and no other API has an entry for them.

So the two Google Cloud offerings agree on the Messages API: either one supports tracing those requests, with any model. They part ways on Managed Agents, which only the Anthropic managed offering includes in its OpenTelemetry support.

If your workload is Messages API calls alone, both offerings meet the need. If you want traced Managed Agents sessions on Google Cloud, plan around Claude Models on Google Cloud (Anthropic managed).